**Questions and answers before a Claude API hackathon**

*We want something running early. Does Anthropic publish full applications?*

Yes. Claude Quickstarts are deployable applications that were built with the Claude API. They are on GitHub at https://github.com/anthropics/claude-quickstarts.

*Half of our group has never built with Claude. Where can they learn in order?*

Point them to Anthropic's courses at https://academy.claude.com/courses. The courses teach building with Claude through lessons that proceed step by step.

*How do those two differ?*

A course is instruction, and a quickstart is an application. Someone who wants to be taught follows a course, while someone who wants a deployable project to start from opens the Quickstarts repository.

*We plan to have Claude help us write the API calls. Is there a short document to give it?*

There is one written for that reader. The "API primer for Claude ingestion" is a concise API guide that is meant to be ingested by Claude, that is, supplied to the model as material to read. Its address is https://platform.claude.com/docs/en/claude_api_primer.

*Is the primer the only resource intended for a model?*

No, it is one of a pair. Claude Platform documentation names two resources for AI ingestion. One is the primer, the concise API guide. The other is llms.txt, a documentation index optimized for large language models (LLMs). The Quickstarts and the courses belong to a separate group, the learning resources.